**Three checks before calling the rejoin API on iOS**

Before an iOS app calls the Zoom contact-center rejoin API, three items should be verified: context setup, rejoin URL settings and the URL types config. These checks address a failure in which rejoining does not work even though the rejoin URL arrived, which happens when the context is uninitialized or the URL scheme does not match. The guidance is from the contact-center skill of the partner-built Zoom plugin for Claude, whose iOS troubleshooting page files it under "Rejoin URL Arrives But Rejoin Fails".